One function named `keep_going()` handles every unfinished reply in a gardening-advice app, always by resending whatever Claude returned. It works after long web searches and fails whenever Claude also asks for the app's own soil-log lookup.

The Claude API reports these two situations with different stop reasons, and each has its own continuation.

`stop_reason: "pause_turn"` means that the server-side agentic loop, in which the API executes server tools such as web search, paused during a long-running turn. The app passes the paused response back as-is, with the same tools.

`stop_reason: "tool_use"` is what a response carries when a waiting server tool call sits beside a call to a client tool, meaning a tool that the app's code runs. Here the app runs the soil-log lookup and sends a user message containing only `tool_result` blocks, one for each client `tool_use` block.